**Where the off switch went**

A conference-scheduling tool has a demo mode in which Claude's access to a remote calendar server's tools is switched off. The code sets `tool_configuration.enabled: false` on the server entry, under the deprecated `mcp-client-2025-04-04` header. The developer is upgrading to `mcp-client-2025-11-20` and needs the new home for that flag.

In the MCP connector, the beta Messages API feature that connects Claude to remote Model Context Protocol servers, tool settings now belong to an MCPToolset in the `tools` array. The field that replaces `tool_configuration.enabled` is `default_config.enabled`, so the demo-mode request carries this toolset:

```json
{
  "tools": [
    {
      "type": "mcp_toolset",
      "mcp_server_name": "calendar",
      "default_config": {"enabled": false}
    }
  ]
}
```

The developer also removes `tool_configuration` from the `mcp_servers` entry named `calendar`, which keeps its `type`, `url`, `name` and `authorization_token`.